**Why `content[0]` isn't the answer text after adding an MCP server**

Code that takes the first content block as Claude's reply picks up the wrong thing once a Messages API request adds an MCP connector server partway through the conversation, which is a beta feature. For every server whose tool list the API fetched, the response leads with a block giving the server's name and its tools. That block's type is `mcp_tool_listing`. Filtering by `type` finds the text wherever it sits, as in this Python SDK loop over the result of `client.beta.messages.create`:

```python
for block in response.content:
    if block.type == "text":
        print(block.text)
```